A repository monthly spend limit caps spending in one repository and is set by an Owner. Claude Code Review and PR Steward have separate limits, and the Owner can set either one or both. The organization's other limits continue to apply. Amounts are in US dollars at list price, before discounts, and the repository's spend resets on the first of each month (UTC).